Claude in Chrome can remain blocked in Claude Code terminal sessions even after an administrator has permitted it next to a deployed `managed-mcp.json`. One cause to check is the denylist: an entry for `claude-in-chrome` in `deniedMcpServers`, the setting that blocks specific MCP servers, keeps the built-in server from running there. That entry wins over the permission granted by `"allowClaudeInChromeWithManagedMcp": true`, a managed setting that requires Claude Code v2.1.282 or later.